**Disconnecting the final link**

Nadia's charity network is ending its contract with an identity vendor. She plans to disconnect its app, the last working sign-in connection in the Claude parent organization, and asks how new staff will be added afterward.

Removing the last connected single sign-on (SSO) or the last connected directory (users and groups synced through SCIM) affects organizations across the parent. It happens by turning the connection off, or by deleting its identity provider, the SSO application, when another remains. Child organizations that used directory sync switch to invite-only provisioning, where admins add users by invitation.

Because Nadia is removing the last SSO, Require SSO also turns off on every domain of the parent organization, and organizations that used just-in-time (JIT) provisioning switch to invite-only too. Multiple identity providers are in beta for parent organizations enrolled in centralized management, on Enterprise plans and Claude Platform.